A bench scientist liked to speak her notes aloud while her gloves were on. After an update, voice input sometimes refused to begin, although an older version in Chrome had kept working in the same circumstances.

The change came with version 0.1.75 of the Claude Science desktop app. The app streams dictation audio to Anthropic's speech-to-text service, and only while a member dictates. From 0.1.75, dictation doesn't start if the app can't use that service. Before that version, in a browser such as Chrome or Edge, the app fell back to the browser's built-in speech recognition when it couldn't use Anthropic's service, and the browser's vendor then processed the audio. That fallback explains why her older setup carried on. Access to the standalone app ended on December 16, 2026 (January 8, 2027 for Enterprise).